**Moving drawings in and out of a company service by hand**

Estimators at a construction firm upload plan files to an internal conversion service by hand, download the results, and then give them to Claude. Their administrator runs a third-party (3P) deployment of Claude Desktop and already lists that service as an `http` server in `managedMcpServers`, the setting for managed MCP servers.

Claude Desktop v19.28495.1 (2026-12-15) added two keys for 3P deployments, both off by default. `mcpFileUploadsEnabled` and `mcpFileDownloadsEnabled` let Claude send a session's files to the `http` servers in `managedMcpServers` and save the files that those servers return. Neither works in SSH or WSL sessions.

Each key covers all of those servers, not only the conversion service. The administrator therefore reviews the whole list and turns the keys on only once he trusts every server in it.